An executor model using the Claude Messages API's beta advisor tool decides when to consult the advisor model, but it cannot attach a question or arguments to the call. What the advisor reads is assembled server-side from the transcript, including the system prompt, tool definitions and earlier turns. This is why every `server_tool_use` block with `name: "advisor"` shows `"input": {}`.